The owner of a residential solar installer approved a project to have Claude sort incoming customer messages, and now she asks whether support is getting cheaper. Her developer has only a monthly total, which swings with the number of installations.

Cost per ticket answers her question better. It is the average cost of resolving each support ticket, so it is stated per ticket instead of per month. Efficient routing should help push this figure down over time.

The developer works out the average for the period before the Claude-based router went live and tracks it afterward. Many organizations aim for a reduction of 10–15 percent once an improved routing system is in place. If the installer started at $20 per ticket, that range means reaching $17 to $18. Benchmarks for this metric vary widely, so the range is a common target and not a fixed standard.